Microsoft Foundry offers the Claude memory tool with status Available on the Messages API, for all models. This matches the support on the first-party Claude API exactly. With the memory tool enabled, Claude checks its memory directory before starting a task and stores what it learns under `/memories`. The tool operates client-side, so on Microsoft Foundry the developer's application still runs each file operation that Claude requests.